The owner of a car-wash chain wants one screen for visits, revenue and memberships. Her contractor sends a current Claude model a four-word request through the Claude API, gets a bare result, and resends the same words several times hoping for a richer version.

Changing the wording is the better move. Modifiers are words added to an instruction that ask for more quality and detail, and they can improve Claude's output. Framing instructions with them is recommended when migrating to current Claude models from earlier generations.

The short form reads:

```text
Create an analytics dashboard
```

The form with modifiers reads:

```text
Create an analytics dashboard. Include as many relevant features and interactions as possible. Go beyond the basics to create a fully-featured implementation.
```

If the contractor wants animations, those should be requested explicitly too.